A gym chain exports its monthly attendance numbers as a spreadsheet and wants an agent to analyze them. So far the developer has been reading the rows into a string and pasting them into the first message, but she would rather give the agent the actual file.

For a Claude Managed Agents session, the first step is to upload it. The Go SDK method is `client.Beta.Files.Upload`, in the beta namespace, and the `File` field of `anthropic.BetaFileUploadParams` accepts an open file such as the one returned by `os.Open`:

```go
csvFile, err := os.Open("data.csv")
if err != nil {
    panic(err)
}
defer csvFile.Close()

file, err := client.Beta.Files.Upload(ctx, anthropic.BetaFileUploadParams{
    File: csvFile,
})
if err != nil {
    panic(err)
}
fmt.Printf("File ID: %s\n", file.ID)
```

The returned `file.ID` identifies the upload. She uses that value as the `FileID` of a file resource when she mounts the spreadsheet in a session through the `Resources` field of `anthropic.BetaSessionNewParams`.